A research lead at an investment firm wants many analyst agents to work through company filings at once, without copying a huge data set for each of them.

The `archil/` demo for Claude Managed Agents, in `managed-agents/self-hosted-sandboxes` of Anthropic's `claude-quickstarts` repository, is built around that problem. Each session runs in an Archil persistent sandbox, a microVM created through the Archil Python SDK. A 70 GB SEC EDGAR data set is mounted as a shared disk.

On the host, the `ant` CLI poller (`ant beta:worker poll`) claims sessions from the environment's work queue, paired with a Python script named `on-work.py`. Every sandbox reads the same disk. For writing, each one checks out its own `reports/<session>/` directory. With shared reads and a separate write directory per session, many analyst sessions run in parallel against one copy of the data.